A retail forecasting team uses Claude Platform on AWS. One developer is writing an administration script and adds a setup step that says "create a secret starting with `sk-ant-admin01-`," copied from a colleague's notes at a previous job.

The step doesn't belong in this setup. That prefix marks a Console Admin API key, a credential for managing a Claude Console organization. On Claude Platform on AWS, a program uses that platform's credentials instead of an Admin API key. The same rule holds on Claude Models on Google Cloud (Anthropic managed), where that platform's own credentials take the key's place.

She rewrites the script to authenticate with the credentials for Claude Platform on AWS. Before building each task, she also checks which Admin API endpoints can be called on that platform.